**Q: I've used `/fast` with Opus 4.7 in Claude Code for ages. That combination still works, right?**

Not since Claude Code 2.1.219 (July 24, 2026). That release removed Opus 4.7 from fast mode. After the change, the `/fast` command applied to two models: Opus 5 and Opus 4.8. If you wanted fast mode on 2.1.219, you needed one of those two.

The same release also updated the claude-api skill so that it defaulted to Claude Opus 5, and the skill gained a migration path from Opus 4.8. Claude Opus 5 (`claude-opus-5`) was itself new to Claude Code in 2.1.219.